The 3D structure viewer in Claude Science handles proteins and other 3D structures stored as `.pdb`, `.cif`, `.mol2` or `.xyz` files. In it, a user can turn the structure, change its style and find residues in its sequence. A separate small-molecule viewer opens `.mol` and `.sdf` files, where drawings, formulas and weights can be compared. Both appear beside the Claude chat on a computer.